Claude API version `2026-10-21` took three request parameters out of the Messages API: `temperature`, `top_p`, and `top_k`. Under this version, a request that includes even one of them gets a 400 error. The rule holds on every model, so switching to a different Claude model does not avoid it. A request carrying this header must omit all three parameters:

```
anthropic-version: 2026-10-21
```